**Q: A colleague told me I shouldn't run my frame-sending loop directly inside the Zoom SDK's start callback. Is he right, or just being cautious?**

He's right. The Zoom plugin's guide to sending raw data with the Windows Meeting SDK treats threading as required, because sending frames inside a callback blocks the SDK. Its advice is to always send from a separate thread. For a virtual camera, `onStartSend()` is the callback that fires when the SDK is ready for frames, and it should launch a detached thread that runs your own sending method, here called `SendFrames()`:

```cpp
void onStartSend() override {
    std::thread([this]() { SendFrames(); }).detach();
}
```